An online retailer writes product descriptions in bulk jobs, and a developer wants an hour-by-hour view of just that work on one model, without the live shopping assistant mixed in. He currently downloads everything and discards rows. The usage endpoint of the legacy Usage and Cost API, for Claude Console organizations, can do the narrowing. Its filters are query parameters ending in brackets, and several can share a request:

```bash
curl "https://api.anthropic.com/v1/organizations/usage_report/messages?\
starting_at=2025-01-15T00:00:00Z&\
ending_at=2025-01-15T23:59:59Z&\
models[]=claude-opus-5-6&\
service_tiers[]=batch&\
context_window[]=0-200k&\
bucket_width=1h" \
  -H "anthropic-version: 2026-10-21" \
  -H "x-api-key: $ANTHROPIC_ADMIN_KEY"
```

`models[]` selects the model, `service_tiers[]` the batch service tier, and `context_window[]` the `0-200k` context window. `bucket_width=1h` makes the results hourly. The call authenticates with an Admin API key.